**Q: We deployed the bundled web search connector and I assumed each employee would log in to Brave the way they log in to GitHub. Where's the sign-in button?**

There isn't one. In Claude Desktop on third-party (3P) deployments, the built-in web search server (`server` value `websearch`) has no user sign-in. It differs in this from the built-in Microsoft 365 and GitHub servers, where the user signs in from the app. For web search, you as the administrator supply the search key with a helper script. The server itself can search through Brave, Tavily, Exa, or a search endpoint that your organization hosts.